**Q: SOA, SOC, SAP, MOP. Expansions, per the anthropics/healthcare protocol template? Stats terms too.**

In the abbreviation list of the clinical trial protocol template in Anthropic's anthropics/healthcare repository, SOA is Schedule of Activities, SOC is System Organ Class, SAP is Statistical Analysis Plan and MOP is Manual of Procedures. Other operational entries are CRF (Case Report Form), eCRF (Electronic Case Report Forms), CMP (Clinical Monitoring Plan) and DCC (Data Coordinating Center). The analysis terms include ITT (Intention-To-Treat), ANCOVA (Analysis of Covariance) and LSMEANS (Least-squares Means). MedDRA is given as Medical Dictionary for Regulatory Activities.